**Are the traces in the single-agent-loop-kit support-desk example captured from live customer traffic?**

No, they are synthetic. Anthropic's single-agent-loop-kit ships 200 synthetic production traces for the support-desk example, stored in `traces/traces.jsonl`. They stand in for production activity at Tamberwick Home, which is itself a made-up company. The file has one line per subagent call, so each line records a call to a subagent, one of the specialists behind the example's router. Keep that unit in mind when reading the file: the line is defined by the subagent call.